# Questions and answers on the skill-creator Post-hoc Analyzer

**Where is the agent defined?**
It lives in the anthropics/claude-plugins-official GitHub repository, in the file `plugins/skill-creator/skills/skill-creator/agents/analyzer.md`, as part of the skill-creator plugin.

**What is it for?**
The Post-hoc Analyzer takes the results of a blind comparison, in which a comparator has picked side A or side B, and works out why the winning skill won. It also generates improvement suggestions.

**What does its prompt contain?**
There are seven parameters. `winner` is "A" or "B". `winner_skill_path` and `loser_skill_path` locate the skills that produced the winning and losing outputs, while `winner_transcript_path` and `loser_transcript_path` locate their execution transcripts. `comparison_result_path` points to the blind comparator's output JSON, and `output_path` says where to save the analysis.

**Does it produce a score of its own?**
Yes, it scores instruction following on a scale of 1 to 10 for each transcript and records specific issues. Four checks inform the score: whether the agent followed the skill's explicit instructions, whether it used the skill's provided tools and scripts, whether it missed opportunities to leverage skill content, and whether it added unnecessary steps not in the skill.

**What does a suggestion look like?**
Each item in the JSON output's `improvement_suggestions` array has a `priority`, a `category`, a `suggestion` and an `expected_impact`. In the template, two sample items are marked "high", one in the "instructions" category and one in "tools". A third is marked "medium" in the "error_handling" category.